Building test datasets, running an evaluation, and grading either with a model or with code are all taught in one place within Claude Academy's course on using Claude through Vertex AI. A lesson on a typical evaluation workflow comes before those steps. In "Claude on Google Cloud", these lessons belong to the module titled "Prompt evaluation", which has its own closing quiz.